`sweep_tokens.png`, `sweep_cost.png` and `sweep_latency.png` are the three plots produced by a tau2-bench sweep in the Code with Claude workshop "Picking the Right Model". The run's measurements are found in `results.json`: pass rate, `agent_cost`, output tokens and generation time. Claude learns how to extract those values and write out the plots from the tau2-bench companion file that ships with the `eval-audit-and-sweep` skill.